The Remote MCP connector, which links AI tools to Remote's global employment infrastructure, has six tools for personal and banking data in its Claude marketplace listing. Four concern personal details: `get_personal_information`, `get_home_address`, `get_emergency_contact` and `get_employee_personal_info`. The other two concern bank accounts: `get_default_bank_account` and `list_bank_accounts`. Together they make up six of the 24 tools that the listing names.